`chronology` is the timeline-building skill of `litigation-legal`, the Litigation Counsel Plugin in Anthropic's claude-for-legal repository. It extracts dated events from the declared document sources and from uploads, removes duplicates, and tags the significance of each event according to the matter theory. It is invoked for one matter as `/litigation-legal:chronology [slug]`, which builds or updates the chronology.